**Keeping answers tight under a lengthy system prompt**

To hold replies short beneath many system instructions, ask for brevity and then repeat the request briefly. The main request tells the model to keep responses focused, brief and concise, to limit disclaimers and caveats, to devote most of the text to the main answer, and to explain at a high level unless someone specifically asks for depth. Close to the end of the prompt, a small block restates the preference. For Claude Opus 5, that closing reminder can use a `<tone_preference>` tag:

```text
<tone_preference>
Keep outputs reasonably concise.
</tone_preference>
```